**My summarization prompt explicitly forbids confidential values. That makes the `compaction` block safe to render in the chat UI, correct?**

That belief is mistaken. When the Claude Messages API runs threshold compaction (the `compact_20260112` edit, in beta under `compact-2026-01-12`), it returns a `compaction` block holding a summary of the earlier conversation. Telling Claude to leave confidential values out is the right instruction to give, but the summary may contain them anyway. The same is true of the default prompt on Claude Opus 5.6 and Claude Sonnet 5.6, which already asks for such values to be omitted.

Don't display the summary to end users. Append the response, `compaction` block included, to your messages so the conversation continues, and skip that block when rendering.